A logistics developer's shipment-tracking agent on the Claude API makes many small lookups per question. His first idea is to swap in a smaller model and accept a few more mistakes.

The Claude Cookbook on latency optimization recommends fixing the agent loop before changing the model. Fewer round trips save time without touching the model's reasoning, and they usually cut cost too, whereas a smaller model or lower effort trades some accuracy for its speed.

Two loop changes fit his case: prefetch the lookup that every task starts with, and return bigger pages for long results. In the cookbook's synthetic eval (November 2, 2026), adding both to Opus 5.5 at high effort with fast mode took p50 task time from 3.7 to 2.7 seconds and cost from $0.0804 to $0.0678 per task. Prefetch did delay the first token there, which matters if users watch for it.